Two details decide which domains an IT team opens for the Claude for M365 add-in: how the organization signs in and where inference goes. Sign-in with Microsoft Entra ID, with inference at the organization's LLM gateway, Amazon Bedrock, Vertex AI, or Microsoft Foundry, calls for the third-party platform (3P) allowlist. Sign-in with Claude accounts, with inference at `api.anthropic.com`, calls for the Anthropic API (1P) allowlist.